A contact centre quality lead wants her team's tool to manage the customer interactions they review in Zoom, and she asks a developer which permission to request and which endpoints come with it.

The developer can answer the first half from the Zoom plugin for Claude. Its classic OAuth scope reference, `classic-scopes.md` in the anthropics/knowledge-work-plugins repository, has a Zoom Quality Management group with two scopes, or named permissions: `qm_interactions:write` and `qm_interactions:write:admin`. Both carry the identical description "Manage the interactions."

The second half stays open. Most entries in the file end with an "Associated APIs" list, but the reference gives none for either of these scopes, so it does not say which endpoints they relate to. The developer reports the two scope names and their description, and tells the lead that no APIs are listed for them.